A publishing coordinator assembling a report notices that charts from different analysts use mismatched titles and attribution notes. In Task 4 of the initiating-coverage skill, from Anthropic's anthropics/financial-services repository, the mandatory revenue charts and the DCF (discounted cash flow) sensitivity heatmap follow one text format. Axis labels are bold 12-point. Titles are bold 14-point, numbered "Figure N - ...", with `pad=20`. A 9-point italic gray attribution line sits near the bottom left.

```python
ax.set_xlabel('Year', fontsize=12, fontweight='bold')
ax.set_title('Figure 4 - Revenue by Geography (2020-2029E)',
             fontsize=14, fontweight='bold', pad=20)
fig.text(0.12, 0.02, 'Source: Company data, [Firm] estimates',
         fontsize=9, style='italic', color='gray')
```

Only the wording of that line varies. Both revenue charts use the template "Source: Company data, [Firm] estimates", while the DCF heatmap uses "Source: [Firm] estimates".